A game studio has spent weeks tuning a localization checker with its own prompt, model and glossary tool. Now its lead agent must review thousands of dialogue files in bulk, and the team wants that exact checker doing the reading. Claude Managed Agents (beta) supports this through dynamic workflows, where an agent writes a workflow and starts a run that spreads work across threads. The studio lists the checker in `workflows.predefined_agents`, inside the lead agent's `multiagent_20261001` block. A listed agent runs with its own configuration, so the tuned model, system prompt and tools come from the checker's own config. This is the same treatment a roster agent gets when a coordinator delegates to it. An agent that the workflow defines for itself would instead run on the session agent's model, with a system prompt supplied by the workflow.